Four flags of the `ant` CLI worker for self-hosted Claude Managed Agents (beta) come with defaults: `--workdir` is `.` (the current directory), `--max-idle` is `60s`, `--max-concurrent-calls` is `1`, and `--log-format` is `text`. Switch the last one to `json` when the logs go to structured log ingestion. Written out in full, the defaults look like this:

```bash
ant beta:worker poll --workdir . --max-idle 60s \
  --max-concurrent-calls 1 --log-format text
```